**Q: My understanding is that the cash-flow-snapshot skill doesn't require QuickBooks and will work from whichever accounting system I've connected. Is that right?**

Yes. The cash-flow-snapshot skill in Anthropic's small-business plugin treats accounting ledgers as peers. Whichever of MYOB, NetSuite, QuickBooks, Xero or Zoho Books is connected supplies the ledger legs, the parts of the forecast that come from the books.

There are four of those legs: accounts receivable (AR) aging with due dates, accounts payable (AP) with due dates, recurring fixed costs, and the cash balance. Not every ledger can supply all four. MYOB, for example, has no bank or cash balances, and with Zoho Books the recurring fixed costs come from the owner or from recurring expenses.